Supported models for Claude Platform's tool search tool, which discovers tool definitions and loads them on demand, cover several generations. Recent IDs on the list include `claude-fable-5-2`, `claude-mythos-5-2`, `claude-opus-5-6`, `claude-sonnet-5-6` and `claude-haiku-5-5`. Earlier ones appear as well, among them `claude-opus-4-8`, `claude-sonnet-4-6`, `claude-opus-4-5-20251101` and `claude-haiku-4-5-20251001`. Both the regex variant and the BM25 variant are available on Claude 4.5 and later models.